Getting the highlights of a Reader document from Claude is done with `reader_get_document_highlights`. When a new highlight is wanted in Reader, the tool is `reader_create_highlight`, and notes on a highlight are set with `reader_set_highlight_notes`. The three tools come from Readwise, a plugin in the Claude marketplace that opens a user's Readwise highlights and Reader documents to Claude.